**Questions and answers on Anthropic's guide to deploying Claude in finance**

**Who is the guide written for?**
Anthropic, which announced its deployment guide for financial services on May 5, 2026, names two audiences. One is the AI leader who has to decide where Claude fits inside the firm, and the other is the engineer who will carry out the rollout.

**Does it help a firm choose among Claude products?**
Yes. A product matrix in the guide addresses when to use Claude Chat, Cowork, Code, the Microsoft 365 add-ins, the Claude Platform, and Claude Managed Agents.

**Are ready-made agents included?**
The guide shares pre-built finance agent templates, and there are 10 of them. Anthropic's examples include month-end closers, general ledger reconcilers, KYC (know your customer) screeners, market researchers, and pitch builders.

**Are those five the whole set?**
No. They are the kinds Anthropic named when it announced the guide, introduced with the word "including," out of a total of 10 templates.

**Which companies appear in the customer stories?**
Moody's, IG Group, Commonwealth Bank of Australia, and AIG are the four firms whose stories the guide carries.